**Update Bundle Repositories (Claude Tag API, beta)**

Update Bundle Repositories replaces the GitHub repositories that a Claude Tag Bundle grants to Claude. There are two lists, one for write access and one for read-only access.

```
POST /v1/organizations/claude_tag/bundles/{bundle_id}/repositories
```

A list omitted from the request is unchanged, and a list sent as null or empty is cleared. Moving a repository between the lists requires sending both of them. Any entry that a list does not already hold must be available to the organization.